growth-pulse is a skill in Anthropic's Small Business plugin, published in the GitHub repository anthropics/knowledge-work-plugins. It answers one question for the owner of a small or medium business: is the growth engine actually working? To do that, it pulls sales trend by channel, funnel conversion, campaign return, best and worst performing products, and customer sentiment from whatever tools are connected. The report it produces closes with the three growth actions worth taking this week.